# Code review: server options for a branding assistant

A developer is adapting the Claude Agent SDK's AskUserQuestion HTML previews demo (TypeScript) and wants Claude to ask clarifying questions through the `AskUserQuestion` tool, with visual options. The submitted `query()` options contain one line:

```ts
toolConfig: { askUserQuestion: { previewFormat: "html" } }
```

**Comment 1: the tool needs a reason to be called.** That line enables previews. The demo pairs it with two more options so that Claude actually uses the tool:

```ts
permissionMode: "plan",
tools: ["AskUserQuestion"],
```

Plan mode frames the conversation as requirements gathering and nudges Claude toward asking first. The `tools` list makes `AskUserQuestion` the only available tool, so actions like writing files or running commands are ruled out.

**Comment 2: choose the prompt behavior deliberately.** A custom `systemPrompt` replaces the default Claude Code instructions entirely, which is how the demo turns Claude into a branding assistant. To keep the defaults and add to them, use `systemPrompt` with `append` instead.

**Comment 3: the answer has to travel back.** In the demo, the server's `canUseTool` callback intercepts the `AskUserQuestion` call, forwards it to the browser, and waits for the user's pick. It then returns:

```ts
{ behavior: "allow", updatedInput: { questions, answers } }
```

The `updatedInput` object carries both `questions` and `answers`, so the new handler should return the same shape.